**`PermissionDenied`: scope and matcher**

The `PermissionDenied` hook event in Claude Code is limited to denials from the auto mode classifier. It does not run when you deny a permission dialog yourself, when a `PreToolUse` hook blocks a call, or when a `deny` rule matches. Its matcher, the filter that decides which events reach the handler, is compared against the tool name and accepts the same values as the `PreToolUse` matcher.